An IT administrator at a design studio is replacing a senior designer's workstation, and the designer wants everything waiting on the new machine, including the interactive pages she built. For Claude Desktop on third-party (3P), the administrator can copy the user's data from one device to the other. This works on devices that get their configuration from MDM or the Enterprise Admin Console.

A copy brings over chats, tasks, and Code sessions; projects, project instructions, and memory; live artifacts, which are interactive pages; designs and slide decks; and design systems that the user added. It also carries scheduled tasks, skills, plugins, attached files, local MCP server settings, and app preferences. Live artifacts are a reason to choose it here, because an export to a zip file leaves them out.